Four places need an `await` in a TypeScript program that streams Claude's tool-use turns: the loop over turns, the loop over each turn's events, the request for a turn's accumulated message, and the runner itself once looping ends. The first two are `for await` loops, the third is `messageStream.finalMessage()`, and the fourth is `await runner`. The object being iterated comes from `client.beta.messages.toolRunner` with `stream: true`, part of the TypeScript SDK's beta tool runner.

```typescript
const runner = client.beta.messages.toolRunner({
  model: "claude-opus-5-6",
  max_tokens: 1024,
  messages,
  tools: [calculateSumTool],
  stream: true
});

for await (const messageStream of runner) {
  for await (const event of messageStream) {
    console.log(event);
  }
  await messageStream.finalMessage();
}
await runner;
```